**Picking a worker from a requirements list**

A bike-share operator lists what its maintenance-planning agent needs: a clean space for each job, a start-up only when a job arrives, and the ability to call the company's own "look up dock status" function. The developer would like to use a command-line program and write no code.

For self-hosted Claude Managed Agents (beta, header `managed-agents-2026-04-01`), the two kinds of worker compare like this:

| Capability | `ant` CLI | SDK (Python, TypeScript, Go) |
| --- | --- | --- |
| Always-on polling | Yes | Yes |
| Sandbox per session | Yes | Yes |
| Webhook-triggered | No | Yes |
| Custom tools | No | Yes |

The clean space is sandbox per session, which either worker handles. Starting on arrival is webhook triggering, and the dock lookup is a custom tool. The `ant` CLI worker supports neither, so this project needs an SDK worker.